**Auto mode for custom tools (Claude changelog, December 9, 2026)**

"Auto mode for custom tools" is an entry in Anthropic's Claude changelog dated December 9, 2026. It announced that custom tools on Claude Managed Agents, the tools that a developer's own app runs, can take any permission policy. The `auto` policy, in which the server checks each tool call, is included. The entry is labeled Beta and is listed for the API account type.